**Can my memory handler open whatever path Claude gives it?**

*My handler for the Claude API memory tool takes the `path` from Claude's call and opens it directly. It works in testing. Is that fine to ship?*

Not as written. For security, confine all memory operations to the `/memories` directory, a safeguard called path traversal protection. The memory tool is client-side, so it is your application that executes each operation on your storage, and the check belongs in your handler. It must reject any path outside `/memories`. A request for `/memories/customer_service_guidelines.xml` falls inside the permitted directory, while a path that leads anywhere else has to be refused. Apply the restriction to every operation, whether Claude is creating, reading, updating, or deleting a file.